To know how long each person spent in a Zoom Video SDK session, a client app needs a join time and a leave time per user. The Zoom plugin's minutes-calculation guide stores these in a `Map` keyed by `user.id`. A join creates an entry holding the name, the current time as `joinTime`, and `leaveTime: null`. A departure looks the entry up and stamps the current time on it. The session's own start goes into `sessionStart` through `onSessionJoin()`. These handlers, `onUserJoin(user)` and `onUserLeave(user)`, belong to the React Native/JavaScript `UsageTracker` class.

```javascript
onUserLeave(user) {
  const participant = this.participants.get(user.id);
  if (participant) {
    participant.leaveTime = new Date();
  }
}
```